**400 error after lowering the advisor's `max_tokens` mid-conversation**

*All I touched was one number in the advisor tool definition. My history has thinking blocks. Why would the Claude Messages API reject that?*

That number is part of `tools`, and editing `tools` invalidates the thinking blocks your conversation history already holds. For the advisor tool (beta), which lets an executor model consult an advisor model, these all count as edits: removing the tool, or changing its `model`, `max_uses`, `max_tokens`, or `caching`.

Whether you see an error depends on the executor. If that model runs the prefix check on thinking blocks, the edited request can come back with a 400. To proceed anyway, have the API drop those blocks by setting `thinking.block_binding.prefix_mismatch_behavior` to `"drop_block"` from that request onward, with the `thinking-binding-controls-2026-08-01` beta header.